A 403 status from the beta endpoint that adds a credential (a secret for an outside service) to a Claude Tag Bundle has five endpoint-specific codes behind it, apart from the general HTTP errors of the Claude API. The response body says which one applies in `error.details.error_code`. For Create Bundle Credential, the five are `remote_sessions_not_enabled`, `organization_level_scoped_api_key_required`, `compliance_configuration_restricted`, `claude_tag_writes_not_enabled` and `api_key_scope_missing`.